Plan mode is the Claude Code mode for changes you want to review first. While it is on, Claude reads files and proposes a plan before it starts the work. You can tell that the mode is active because the status bar displays `⏸ plan mode on`. This command launches Claude Code in plan mode:

```bash
claude --permission-mode plan
```